**Caller identity as the owner of a fallback credit token**

Caller identity is what a fallback credit token is bound to on Amazon Bedrock and on Claude Models on Google Cloud (Google managed), two platforms that have no workspaces. The token is issued with a refusal and redeemed on a retry to another model, under the beta `fallback-credit-2026-07-01`. Because of that binding, the retry has to be sent with the credentials of the refused request. When it isn't, these platforms return the 400 wrong-organization error with different wording: it ends with `this account` where other platforms say `this organization`.